Only approved network addresses can reach the GitHub Enterprise Cloud organization that Samuel administers for an architecture software firm. After the team turns on automated pull request reviews, the reviewer can't get to any repository.

Code Review for Claude Code works through the Claude GitHub App, and an organization that restricts access by IP address may leave the App unable to access its repositories. The fix is to enable IP allow list inheritance for installed GitHub Apps in the GitHub enterprise settings. The Claude GitHub App registers its IP ranges, so turning on that setting allows access without manual configuration, and Samuel doesn't have to type in any addresses.

Code Review is available on Team and Enterprise plans. Organizations with zero data retention enabled can't use it.